For a vintage car parts finder, a developer has drafted a scoring routine that would inspect each batch of search hits and decide whether another query is worthwhile. The plan is to run it between Claude's lookups.

With `web_search` on the Claude API, the application has no step between lookups in which to run it. `web_search` is a server-executed tool, and such tools iterate in their own loop inside Anthropic's infrastructure. Claude searches, reads the results, determines whether to search again and repeats until it has what it needs, all without the application participating.

The developer enables the tool in the request, drops the routine and reads the answer, along with the `server_tool_use` blocks that show what ran. The internal loop does have an iteration limit. Reaching it mid-task returns `stop_reason: "pause_turn"`, and the app re-sends the conversation, paused response included, to continue.